**I subscribed to Claude on a Tuesday, so I figured my weekly limit renews on Tuesdays, or maybe seven days after my first message. Which is it?**

It follows neither of those. On paid Claude plans, weekly usage limits reset at a fixed time each week that is assigned to your account. That day and time stay the same no matter when your subscription began or when you start using Claude, and each cycle brings your full weekly allowance. This is unlike the five-hour session limit, whose period does start with your first message. To find your own schedule, look in Settings > Usage, which shows your next reset time.